In the Python SDK, `installation_settings.remove` under `client.organization.plugins` deletes the installation setting that one target holds on an organization-owned plugin, using the Claude Enterprise Plugins API and the `write:plugins` scope. The target comes first, here a group's `rbac_group_` ID, and the plugin is named with the `plugin_id` keyword. The object that comes back exposes `plugin_id`.

```python
client = anthropic.Anthropic()

removed_setting = client.organization.plugins.installation_settings.remove(
    "rbac_group_01F3xQqQzXyWvUtSrQpOnMlK",
    plugin_id="plugin_01Hq3vX8kZcN2mB7pR4tY9wL",
)

print(f"plugin_id: {removed_setting.plugin_id}")
```